**Can I remove "always allow" for MCP tools that write data but keep it for the read-only ones?**

Yes. In Claude Desktop on 3P 19.9903.0 or later, set `mcpWriteToolsAlwaysAllowEnabled` to `false`. In the Claude tab, this ends standing approvals only for tools that their server doesn't mark as read-only. Users can still approve such a tool for the rest of the task.

The key has gaps. It doesn't reach the runs of scheduled tasks, a tool that your `toolPolicy` sets to `"allow"`, or local Code sessions. From 20.12914.0, one local case is covered: the built-in Microsoft 365 connector's write tools. Auto mode is unaffected too, since the key adds no prompt there and the safety classifier still makes the decision.